**`SamplingMessage.content` (MCP)**

The `content` field of a Model Context Protocol (MCP) `SamplingMessage` takes one of two forms: a single `SamplingMessageContentBlock`, or an array of such blocks. A message with only one block can therefore hold the block directly, with no surrounding array:

```json
{
  "role": "user",
  "content": {
    "type": "text",
    "text": "What is the capital of France?"
  }
}
```

`SamplingMessage` is deprecated as of protocol version 2026-07-28 (SEP-2577) and remains in the specification for at least twelve months.